Amara ships a Claude Code plugin that connects to her company's MCP server, and she wants a user-supplied token to reach the request headers. She passes it as an argument to the server's `headersHelper` command, and Claude Code reports:

```text
headersHelper for MCP server 'internal-api' references ${user_config.*}. The substituted value would be passed to a shell; read the value inside the helper script instead (e.g. from an env var set in the server's "env" block).
```

Since v2.1.207, Claude Code refuses a `${user_config.KEY}` plugin option in a command bound for a shell, where `$(...)`, backticks, or `;` in the value would run as code. Amara has two fixes. She can move `${user_config.KEY}` into the server's `headers` field, which isn't shell-parsed. Or she can keep the helper script and read the value inside it, for example from an environment variable set in the server's `"env"` block.